With Go 1.26.11 or later, you can build the Claude Platform command-line tool from source. The result goes into `$(go env GOPATH)/bin`, so add that directory with `export PATH="$PATH:$(go env GOPATH)/bin"` when your `PATH` lacks it. The build command is `go install github.com/anthropics/anthropic-cli/v2/cmd/ant@latest`. On macOS, Homebrew offers another route to the same `ant` CLI:

```bash
brew install anthropics/tap/ant
```